The appointment bot for a dog-grooming franchise states its cancellation rule twice in the prompt. When the developer asks `/claude-api latency-optimize` whether that prompt could be cleaner, she wants to tell her manager the fix will speed up replies.

What she receives is a finding drawn from `/claude-api prompt-audit`, in three parts: where the issue sits in the prompt, which pattern it matches, and what edit would address it. Here that reads roughly as the second cancellation paragraph, a repeated instruction, remove it.

She can't report a speedup yet. The edit is a proposal until two things are shown on this Claude API workload: the project's eval confirms quality held, and a measurement confirms the wait fell. The measurement times the current prompt beside the edited one on the same tasks in one run. Without an eval, any timings are labeled "quality not checked".